**`session.status_terminated` in place of an ending notice**

`session.status_terminated` is what a Claude Managed Agents (beta) client receives when a session with dynamic workflow runs is archived or terminated. Those runs end with the session. Ordinarily the server would send the agent an ending notice for each finished run and the agent would take a turn on it, but here both steps are skipped. A client loop treats this event as an exit and does not wait for a closing response from the agent.